**A one-sentence plugin command without a Markdown file**

When a command is as short as a request to summarize the repository, a Claude Code plugin can define it in the manifest. To make `/my-plugin:about` available, put this in `.claude-plugin/plugin.json`, load the plugin, and check the result by running the command in the session:

```json
{
  "name": "my-plugin",
  "commands": {
    "about": {
      "content": "Summarize what this repository does in three sentences.",
      "description": "Summarize the repository"
    }
  }
}
```

Setting the `commands` key replaces the scan of `commands/`. The field that carries the command's text inline is `content`.